A university IT team lets staff ask Claude about room schedules through a private server. The tunnel shows "This is a beta tunnel" in claude.ai, and the team lead wants a ticket list in the right sequence.

In Claude Enterprise, an MCP tunnel with that banner can't be upgraded in place and has to be replaced in this order:

1. Set up a new tunnel next to the old install, named `mcp-tunnel-3`, through the test tool call.
2. Have an Owner add the new connectors.
3. Ask members to connect again.
4. Have an Owner remove the old connectors once members have connected.
5. Stop the old install.
6. Have the Owner archive the old tunnel, which is permanent.
7. Delete the old credentials.

Steps 2 to 4 exist because the new tunnel's domain gives each connector a new URL.